# Timeline of an employment-legal practice profile

The employment-legal plugin in Anthropic's claude-for-legal GitHub repository stores what it knows about a company in a practice profile, a configuration file produced by its `cold-start-interview` skill. The skill's closing notes sketch how that profile is expected to develop.

**The first ten minutes.** The user runs `/employment-legal:cold-start-interview`. The closing note claims that ten minutes of setup is enough for a working profile.

**Whenever a small fix is needed.** For a quick change, the user edits the config file directly.

**As the company's footprint grows.** The jurisdiction list, covering states and countries with employees, is one of three settings that the skill says people adjust most.

**As judgment about risk sharpens.** The high-risk termination flags are the second of those settings. Users change them while calibrating which flags mark real danger and which are noise.

**As reporting lines shift.** The third is the escalation matrix, which is revised to follow the organization.

**When connections need another look.** One command re-checks what is connected:

```
/employment-legal:cold-start-interview --check-integrations
```

**After a month of use.** By the note's claim, the profile at this point "reads like you wrote it yourself."

**When a fresh pass is wanted.** A full re-interview remains available after setup:

```
/employment-legal:cold-start-interview --redo
```

Only two of these points carry a stated duration, the ten minutes and the month, and both are the plugin's own claims about what setup and continued use deliver. The other entries are tied to events or needs and follow no fixed order.